Diego, a freelance developer, is adding live video to a Linux control panel for a theater. Frames reach his code through callbacks, and he wants to update the window safely from them. He also expects to port the panel to a second toolkit later and wonders whether the same technique will carry over.

The two toolkits use different mechanisms. In the Qt vs GTK comparison of the Zoom plugin's SDK wrappers guide, from Anthropic's knowledge-work-plugins repository, Qt handles threading with signals/slots plus QMetaObject, while GTK handles it with the Glib main loop plus idle callbacks.

For Qt, the guide's Zoom Video SDK sample queues the update onto the Qt main thread:

```cpp
QMetaObject::invokeMethod(m_videoWidget, [this, frame]() {
    m_videoWidget->updateFrame(frame);
}, Qt::QueuedConnection);
```

The sample describes this as a thread-safe UI update using Qt's event system. A GTK port would rely on Glib's main loop and idle callbacks for threading.